A new customer has just signed up for the recipe-planning app that Tomás maintains, and the app is about to send its first request to Claude on her behalf. Tomás needs an identifier that ties this request, and later ones, to her.

In the User Profiles API on the Claude platform, the step that produces this identifier is Create User Profile:

```
POST /v1/user_profiles
```

The call registers one of the platform's end customers as a user profile, the record that represents that customer, and returns an ID. Tomás sends this ID on the requests that his app makes for the customer, which is how each request names who it is for. The same ID fills the `{user_profile_id}` slot in the paths that later get, update or delete the profile.